**Watching a RAG evaluation's score before it finishes**

At about 4 to 5 seconds a question, grading 100 questions takes several minutes, and interim scores show progress along the way. One recorded run displayed 0.6750 after 40 questions and 0.68 after 50. Those figures came from Claude 3 Haiku as the answer generator and Claude 3.5 Sonnet as the judge, so current models should not be expected to reproduce them. The interim score is the running accuracy printed by the end-to-end evaluation in "Retrieval augmented generation", a Claude Cookbook guide published July 2, 2024.